An organization invite can be created, retrieved, listed or deleted with the Anthropic Rust SDK, but no `update` method exists for editing one. When an invite should no longer exist, the request is a DELETE on `/v1/organizations/invites/{invite_id}`, and the awaited result is of type `InviteDeleteResponse`. In Rust that request is the beta method `client.beta().organization().invites().delete(InviteDeleteParams)`.

```text
client.beta().organization().invites()
  create, retrieve, list, delete   (no update)
  delete(InviteDeleteParams) -> InviteDeleteResponse
```